**Q: Hey, puzzled analyst here. Most of our people show more sessions in List User Activity since late November 2026, yet a few show fewer. Bug?**

Both directions were expected. The Claude Enterprise Analytics API changed its session rule for Chat and Cowork unified on November 20, 2026, with a gradual rollout, and `sessions.distinct_session_count` could be higher, or lower for some users.

Two neighboring numbers in `chat_cowork_unified_metrics` could move as well. `chat.distinct_conversation_count` could be higher, because a chat counted there on every day that it received a message, including a message counted in `sessions`. Artifact counts could also move between the `chat` and `sessions` objects.